A policy researcher spends an afternoon searching for one complete Medicaid provider manual for Ohio and another for Maryland, and finds neither. According to the state Medicaid policy checklist in the fraud-detection skill of Anthropic's anthropics/healthcare repository, the search fails because neither state gathers its policy in one place.

Ohio has no single manual. Its policy consists of the OAC 5160-xx regulatory chapters, published as HTML, plus billing-guideline PDFs from ODM, and the `static/*` paths need a browser. Maryland has no manual hub. Its policy consists of the COMAR 10.09.xx chapters, published as per-section HTML, plus scattered manual and fee-schedule PDFs from MDH. For Maryland, the checklist notes that curl, the command-line download tool, succeeds with no login.